**Missing skills or Add option in Claude.ai**

Skills, or the Add option within it, may not be visible to an individual Claude.ai user. The thing to check is "Code execution": searching Settings for that term finds it, and it needs to be on. Members of a Team or Enterprise plan take the issue to their team admin. With Add available, the user can go on to upload the zip file for the Prior Auth Review sample skill.